**Q: Claude suggested a side task in the Claude Desktop Code tab. How do I spin it off, and can it use a different model?**

On the current layout, where the environment selector sits under the prompt box, click **Start session** on the suggestion to run the task in a separate session. This works in local, SSH, and cloud sessions. To change the new session's environment, model, worktree, or permissions, click **Options** first, before you start it.

When you start it from a local or SSH session, the new session uses the current session's environment by default, and it appears under the current session in the sidebar.